A brainstorming app for product designers lets users branch a chat and explore two ideas from the same point. Its developer, using Claude Opus 5.6 on the Claude API, strips the thinking blocks from each branch, fearing that a new session ID or another user would get them rejected.

The stripping isn't needed. The prefix check takes what precedes each thinking block in the current request (`system`, `tools`, and earlier messages) and compares it with what the block's `signature` recorded when Claude produced it. The previous request has no role in the comparison. Sessions, IDs, and users aren't examined either, only content. Identical content therefore passes in a new request or in a fork. To branch, the app copies the history exactly, including assistant turns as the API returned them, and adds each branch's new message at the end.